**Q: I'm writing a renderer for Claude's output with the Python Agent SDK and want my type checks to be exhaustive. I handle text, tool use, and tool results. Is that all of them?**

You have three of six. The Python Agent SDK defines `ContentBlock` as the union type of all content blocks:

```python
ContentBlock = (
    TextBlock
 | ThinkingBlock
 | ToolUseBlock
 | ToolResultBlock
 | ServerToolUseBlock
 | ServerToolResultBlock
)
```

Your code covers `TextBlock`, `ToolUseBlock`, and `ToolResultBlock`. The members still missing are `ThinkingBlock`, which holds thinking content for models with thinking capability, plus `ServerToolUseBlock` and `ServerToolResultBlock`. Add a branch for each of those three, and annotate the renderer's argument as `ContentBlock` so that the signature accepts any member of the union.